**Q: A teammate says prompt caching on the Claude API is a five-minute job: sprinkle in the markers at the end and ship. I'm starting a new service. Is there anything to design up front?**

There is: the order in which your code assembles the prompt. Claude API prompt caching is a prefix match, meaning any change invalidates everything after it. The `cache_control` markers only set breakpoints within the rendered prompt, and they can't rescue content that sits behind something volatile.

Design the prompt-building path around that constraint, with stable content first and changing content last. With the right ordering, most caching works for free. With the wrong ordering, such as a random ID placed ahead of your large instructions, no number of `cache_control` markers will help.